**Q: When I start Claude Code with `--add-dir` and say No at the trust prompt, it quits, right? That's what I remember.**

That was the earlier behavior, but it changed in Claude Code 2.1.336. Answering No at the startup `--add-dir` trust prompt now starts the session without that directory in most cases, instead of exiting. The qualifier "in most cases" matters, since No does not always lead into a session. If you want to leave at that prompt, press Esc, which still exits. In short, No generally means continuing without the extra directory, and Esc means exiting.